**Q: A colleague told me non-lawyers get a cut-down version of the privacy-legal plugin. Is that true?**

That's mistaken. In Anthropic's claude-for-legal repository, the privacy-legal plugin's `cold-start-interview` skill tells Claude to inform non-lawyer users that every feature is open to them: triage, DPA (data processing agreement) review, PIAs (privacy impact assessments), DSAR (data subject access request) responses, reg-gap analysis and policy monitoring. One thing that does change is the framing. Outputs come as research for attorney review, not as verdicts, so instead of "cleared to sign" the user gets "here's what I found and here are the questions to ask before you sign." The skill instructs Claude to give this notice once and not to repeat it on every output.